**Q: Our repo is public. I figured the Claude Code GitHub Action blocks strangers right away, so a random "@claude" comment costs nothing. Why do our cloud audit logs show sign-ins from those runs?**

The action does reject users without write access, but the check comes late. In a Claude Code GitHub Actions workflow for Amazon Bedrock, Google Cloud's Agent Platform, or Microsoft Foundry, the credential steps run before the `anthropics/claude-code-action` step looks at the commenter's write access. On a public repository, any user's comment containing the trigger phrase starts the workflow. By the time an unauthorized user is turned away, the workflow has already generated an App token and signed in to your cloud provider, which leaves audit-log entries and consumes Actions minutes. To avoid those runs, add a step that verifies the commenter's write access and place it before the credential steps.